`artifactsDeviceAccessEnabled`, when set to `true`, lets live artifacts use the camera and the microphone in Claude Desktop on third-party (3P). Live artifacts are interactive pages that Claude saves on the device, and one can save what it captures or send it to Claude. The key is off until an administrator sets it, and it requires version 20.3155.0 or later, so devices should be updated first. Claude Desktop asks the user before a live artifact's first camera or microphone use, and the user can change the answer under **Permissions** in the live artifact's **⋯** menu.